**Q: A colleague told me the n8n plugin for Claude can publish a workflow but has no way to reverse that, so I'd need to open n8n myself to take it back. Is that so?**

Your colleague is mistaken. The n8n plugin for Claude lists a tool for each direction: `publish_workflow` publishes an n8n workflow, and `unpublish_workflow` unpublishes one. The two appear next to each other in the tool list on the plugin's Claude marketplace page, claude.com/marketplace/plugins/n8n. Since the plugin lets you talk to your n8n instance directly from Claude, both publishing and unpublishing are available from there.